# Worked example: adding refusal fallbacks to a cURL request for Claude Fable 5.2

A developer already has a shell script that sends messages to the Claude API over raw HTTP, and she wants declined requests on `claude-fable-5-2` to be retried on another model. Her script carries the three headers found on any standard call: `Content-Type: application/json`, the API key in `x-api-key`, and `anthropic-version: 2026-10-21`.

On Claude Fable 5.2, safety classifiers may decline a request, which returns HTTP 200 with `stop_reason: "refusal"`. Fallbacks are opt-in: with the `fallbacks` parameter, the API re-runs the request on a fallback model inside the same call. This is a beta feature, so the request needs a fourth header, `anthropic-beta`, whose value is the beta feature ID.

```bash
export ANTHROPIC_API_KEY="your-api-key"

curl -s https://api.anthropic.com/v1/messages \
  -H "Content-Type: application/json" \
  -H "x-api-key: $ANTHROPIC_API_KEY" \
  -H "anthropic-version: 2026-10-21" \
  -H "anthropic-beta: server-side-fallback-2026-07-01" \
  -d '{
    "model": "claude-fable-5-2",
    "max_tokens": 16000,
    "fallbacks": [{"model": "claude-opus-4-8"}],
    "messages": [{"role": "user", "content": "Hello"}]
  }'
```

Authentication did not change. The key exported into `ANTHROPIC_API_KEY` still travels in `x-api-key`, and the beta header is added alongside the three standard headers rather than replacing any of them.

The array form of `fallbacks` used here accepts `server-side-fallback-2026-06-01` or `server-side-fallback-2026-07-01`; the scalar form `fallbacks: "default"` needs the `-2026-07-01` value, and any other `server-side-fallback-*` value returns a 400. The Batches API rejects the parameter. It is unavailable on Amazon Bedrock, Vertex AI and Microsoft Foundry, and it is not listed for Claude Platform on AWS.

If her API key were scoped to the whole organization, the call would also need the other conditional header, `anthropic-workspace-id`, with a `wrkspc_...` ID. Admin API requests are the exception, since they refuse that header.